`ir_swap` in price mode is the call that builds the swap curve in `/analyze-swap-curve`, a command of the LSEG Financial Analytics Plugin in anthropics/financial-services. The command tells Claude to price six standard tenors, meaning swap maturities: 2Y, 5Y, 7Y, 10Y, 20Y and 30Y. At each tenor Claude extracts two values, the par swap rate and the DV01, which is the swap's sensitivity to a one basis point move in rates. This is the third step of the workflow.